# How to Record New Information with the memory-management Skill

The memory-management skill in Anthropic's productivity plugin (repository anthropics/knowledge-work-plugins) tells Claude what to do when a user says "remember this" or "X means Y". It uses two stores: `CLAUDE.md`, a compact working-memory file, and `memory/`, a directory of complete records. The destination depends on what kind of item is being saved.

**An acronym, term or piece of shorthand.** Add it to `memory/glossary.md`. If it is frequently used, put it in the Quick Glossary of `CLAUDE.md` too.

**A person.** Create or update `memory/people/{name}.md`. Add the person to Key People in `CLAUDE.md` if they are important. Write down their nicknames, which the skill describes as "critical for decoding".

**A project.** Create or update `memory/projects/{name}.md`, and list it under Active Projects in `CLAUDE.md` if it is current. Capture codenames and informal names as well. The skill's sample project goes by both "Phoenix" and "the migration".

**A preference.** Add it to the Preferences section of `CLAUDE.md`. All preferences live there, and `memory/` has no matching file. The skill's sample section reads:

```markdown
## Preferences
- 25-min meetings with buffers
- Async-first, Slack over email
- No meetings Friday afternoons
```

While writing any of these entries, follow the skill's formatting conventions:

- Name files in lowercase with hyphens, as in `todd-martinez.md` or `project-phoenix.md`.
- Bold the terms in `CLAUDE.md` so the file is easy to scan.
- Lay out the glossary as tables for easy lookup.
- Always record nicknames and alternate names.